A podcast network's internal HTTP wrapper adds `?ts=` and a timestamp to every outgoing URL to defeat caching. Routed through it, the call for the company's Claude Enterprise security results fails each time, although the same call works from a terminal.

The Compliance API's Security posture endpoint, `GET /v1/compliance/organizations/{organization_id}/security_posture`, accepts no query parameters at all, so the timestamp triggers a 400 `invalid_request_error`. Two other things produce that 400: an `anthropic-version` header that is missing or invalid, and a parent organization for which the Compliance API is not enabled.

The error body has the same shape as elsewhere in the Compliance API, and `error.message` names what to fix, so logging that field settles which cause applies. The developer turns off the timestamp for this URL and confirms the wrapper still forwards `anthropic-version: 2026-10-21`.